A person who has a Claude account can use that account as their way into another app. The feature that makes this possible is called signing in to other apps with Claude, and it is in beta. Team plan users do it from the app's own site, while Enterprise plan users cannot sign up for an app during the step of connecting it to Claude.